Budget decisions can rest on wrong numbers when conversion tracking is misconfigured or not firing. To catch that beforehand, an advertiser can have each platform's conversion actions checked, along with the Meta Pixel and Conversions API, Google Tag Manager and GA4 (Google Analytics). These checks are the conversion-tracking audits offered by Adspirer Marketing Analytics & Attribution, a read-only Claude marketplace plugin.